**Troubleshooting: a skill or plugin doesn't work in Claude Enterprise**

A skill is a folder of instructions, scripts and resources that Claude loads for a task. A plugin bundles skills with components such as connectors and sub-agents, so a whole toolkit installs at once. When either fails for members, match the symptom below.

**No member can use any skill.** Skills require code execution, so two settings must be on in Organization settings: Skills, and "Cloud code execution and file creation". Having only one of them on is not enough.

**The code execution setting seems to be missing.** Some consoles still show it under the name "Code execution and file creation". It is the same setting.

**One particular skill is unavailable.** Find out which capability that skill needs. Some skills run code, some search the web and some read files, and a skill runs only when the capability it needs is on. If that capability is switched off organization-wide, the skill isn't available at all. A research summarizer requested by a finance team disappears this way when a capability it depends on is off. To prevent this, check both toggles together whenever you enable a capability: the capability itself, and the skills that teams will rely on that need it.

**A plugin installed, but the member can't use one of its connectors.** Look at the member's groups. A plugin works with what is already there and can't give a member a connector or capability that their groups don't include. Installing the plugin again won't change that access.